A law student has a habit her partner keeps pointing out: when a question is hard, she answers a different one. She records herself to catch it, but reviewing the audio takes longer than the practice did.

In the Claude Academy debate practice example, Claude builds a Debate Practice Simulator as a React artifact, an interactive tool, and its Practice Interface targets this habit. A visual dashboard tracks strong arguments, weak responses and dodged questions. Claude evaluates each response in real time for logic, evidence and rhetoric. The difficulty is adaptive, so the opponent presses harder on dodges and acknowledges strong points. She can ask Claude for such a simulator on her own topic, request feedback after each round, and allow the artifact to use Claude when the first-time request appears.